Software testers at a hotel-booking startup want one enormous file of made-up reservations to seed a staging database. Their script asks Claude Opus 4.6 for close to the largest reply possible and waits to receive it as a single finished response.

The size is within reach: Claude Opus 4.6, an older Opus, supports 128K max output tokens and a 1M context window. Large outputs on this model require streaming, however. With streaming the response is delivered in pieces as it is generated, so the script should make a streaming request and append the text to the file as it arrives.

Adaptive thinking, in which the model reasons before answering, is supported on Claude Opus 4.6 and is the recommended mode:

```
thinking: {type: "adaptive"}
```

If the dataset needs more than 128K tokens, the testers have to divide it across several requests.